A vendor term that lands outside the fallback range stated in a team's playbook calls for a strong push, followed by escalation if the vendor holds firm, and is rated 🟠 High. A term that is a deal-breaker or sits on the team's "never accept" list must be fixed before anyone signs, and is rated 🔴 Critical. Both definitions come from the severity calibration table in the vendor-agreement-review skill of the commercial-legal plugin, found in anthropics/claude-for-legal on GitHub.